An application built on a version of Claude's text editor tool older than `text_editor_20250728` cannot use the tool-definition setting that controls truncation of large files during viewing. Those earlier versions are not compatible with it. The setting is `max_characters`, an optional parameter, and it works from `text_editor_20250728` onward. A developer who wants it should check the `type` value in the tool definition first.

```python
{"type": "text_editor_20250728", "name": "str_replace_based_edit_tool", "max_characters": 10000}
```